A participant who wants to reach the Model Context Protocol project about something its antitrust rules cover, such as conduct in a project meeting, does so by email. The subject line should reference "Antitrust Policy". The contact address that the MCP Antitrust Policy gives for these messages is antitrust@modelcontextprotocol.io.